In the Claude API tool search tool, `defer_loading: true` marks a tool whose definition stays out of the context window until Claude discovers it through a search. Such a tool cannot also carry `cache_control`, the field that sets a prompt cache breakpoint. A request that puts both on the same tool definition is rejected with a 400 error. The breakpoint belongs on a non-deferred tool, meaning one that loads up front.